**Why a newly stored plugin version has no scan object**

A plugin version stored while a compliance configuration prevents content scanning is left unscanned, and Claude Platform's Plugins API shows it as `content_scan: null`. Customer-managed encryption keys and zero data retention are examples of such configurations. Storing a new version is the step to take during that period, since a new scan cannot run until the configuration is removed. Once it has been removed, obtain a new scan. The sign that a configuration prevented a version's scan is a `content_scan` whose `status` is `errored` and whose `reason` is `null`.